**How Claude API rate limits are organized**

*New here. I pictured one big requests-per-minute number for everything we do on the Claude API. Is that how it works?*

There isn't a single number. Rate limits are set per organization and split into groups. A group covers either a model family or another part of the API, such as `batch`, `files` or `web_search`, and each group has its own limits.

In the Claude Cookbook's sample organization, the `batch` group had `requests_per_minute=4,000`, while the group covering `claude-sonnet-5` had `requests_per_minute=10,000`. Those were that organization's values, so check your own. An organization admin can read every group through the Admin API with `client.beta.organization.rate_limits.list()` in the Python SDK (`anthropic>=1.1.0`). The Admin API isn't available for individual accounts.